A paralegal learns on Monday morning that the firm has taken on a new company and its first dispute. She has to get both set up in RelativityOne, and she asks whether Claude has any means of helping.

With the Relativity plugin from the Claude marketplace, six tools deal with RelativityOne clients and matters. Standing up matters is one of the plugin's stated purposes. The tools come in two matching sets of list, create and edit:

- Clients: `relone_list_clients`, `relone_create_client`, `relone_edit_client`
- Matters: `relone_list_matters`, `relone_create_matter`, `relone_edit_matter`

For her task, the list tools are the ones for seeing what already exists. `relone_create_client` fits the new company and `relone_create_matter` fits the dispute. If a detail needs correcting later, `relone_edit_client` and `relone_edit_matter` are the tools for changes.